**How do I configure memory syncing on a self-hosted worker?**

*I run the `ant` CLI worker for Managed Agents and expected a flag to tune memory sync. Which one is it?*

The `ant` CLI worker always runs with the default memory settings. To change them in Claude Managed Agents (beta), use `EnvironmentWorker` from the Python, TypeScript or Go SDK, which has two options for this (Python names shown):

* `memory_sync_interval` sets the shortest time between two syncs, 15 seconds by default.
* `memory_sync_deletions` decides whether local deletions are also applied to the memory store, `"enabled"` by default.

Pass them at whatever point your code constructs the worker. A webhook handler that builds the worker counts too.